Dana has joined a team halfway through a migration and must pick up the next module. She needs to know where each old behavior went, what was changed on purpose and what was dropped.

Step 4 of the code-modernization plugin's `modernize-transform` command has Claude write that record to `modernized/$system/$module/TRANSFORMATION_NOTES.md`, where `$system` and `$module` name the system and the transformed module. The file holds a mapping table from legacy file:lines to target file:lines, per behavior, and the deliberate deviations with their rationale. It lists what was not migrated, such as dead code and unreachable branches, and why. It also carries the executed-case count and the canary result, which records how many tests failed when the new code was briefly broken on purpose. The follow-ups for the next dependent module are the part that tells Dana where to begin.